Remote Control sessions in Claude Code accept attachments from the remote device. In the Claude app or at claude.ai/code, you can attach a photo or a file, and a caption is optional. The two kinds are handled differently. Claude sees an attached photo directly, as part of your message. Any other file is downloaded to your machine by Claude Code and then passed to Claude as an `@` file reference.